**Troubleshooting: Claude and the Databricks Connectors**

*The organization owner cannot get a Databricks connector working.* Check the Databricks side first. A Databricks workspace admin has to turn on Managed MCP Servers on the workspace Previews page before the connectors are added to Claude. Next, ask whether the workspace restricts incoming IP addresses. If it does, the admin must also allow Claude's IP addresses.

*The owner added the connectors, but a teammate's Claude is not using Databricks.* Adding a connector for the organization and connecting it are separate steps. Each user connects every Databricks connector from their own connectors, so a teammate who connected only one of them should connect the others.

*Claude reaches a table or runs a function for one colleague but not for another.* Compare their Databricks permissions. When a person signs in with their own Databricks account, Claude can only access data and execute functions that the account has permission to use in Unity Catalog, the layer through which Claude reaches the workspace's data. Two accounts with different permissions therefore give Claude different reach.

*Natural language questions cover only part of the workspace.* Confirm which Genie connector is in use. Genie is the Databricks interface that translates plain English into SQL, and the Genie Agent Server connector provides that translation for just one Genie Agent. The Databricks Genie connector, listed in Claude's connectors directory, is a different connector. It connects to Databricks's Genie One MCP server and answers questions across the workspace.